The address `mcp.functionize.com` is where a connector called Functionize connects. Linking Claude with the hosted Functionize MCP server is the stated job of the plugin that carries this connector. That plugin, found in the Claude marketplace on claude.com, is Functionize MCP, and the connector is one of the components that its listing shows as included.